**We're a bank that has run a few AI pilots and now wants real agents in production. Has Anthropic published anything for that situation?**

Yes. "The Financial Services Guide to Building Autonomous AI Agents," published on claude.com, addresses financial institutions that want to move beyond AI experiments to production-scale deployments, ones that meet the compliance, security and performance standards the institution requires. The guide sets out to demonstrate how to build secure, scalable AI agents using Claude, Anthropic's family of foundational models. In the approach it describes, Claude is deployed through Amazon Bedrock's fully managed generative AI infrastructure. The guide's listed reading time is 33 minutes.